Sanjay's operations team usually unpacks tools into a group-writable folder and points a symbolic link at the current version. He intends to do the same with the two programs that Claude Desktop runs on Linux hosts for SSH remote sessions.

That pattern breaks the conditions for preinstalled copies of the remote server and Claude Code in `/usr/libexec/claude-desktop-ssh`. Root must own both files and every parent folder, and no group or other account may be able to write to any of them. SSH users still need to enter the folders and to read and run both files. Each program has to be a regular file with no setuid bit, setgid bit or file capabilities. Neither the folder nor anything inside it can be a symbolic link.

Sanjay installs real copies with `install -m 0755 -o root -g root` and verifies the result himself, since Claude Desktop doesn't find every fault.